Adding six languages at once leaves a flashcard app with 700,000 vocabulary cards that need example sentences from Claude. The company is on the Scale usage tier and would like all of the work waiting in line together.

The standard Scale limits for the Claude Message Batches API fall short of that. They allow 500,000 batch requests (the individual parts of a Message Batch) in the processing queue, 100,000 batch requests per batch, and 4,000 requests per minute. Five full batches fit at one time, and the other two go in as queued requests are processed.

To go beyond Scale, the company contacts sales through the Rate limits page in the Claude Console (`platform.claude.com/spending/rate-limits`). An organization on Claude Models on Google Cloud (Anthropic managed) or Claude Platform on AWS uses **Request higher limits** on that page instead, if the button appears.